**When a skill's or subagent's effort override ends**

Once the turn in which a Claude Code skill ran is over, the reasoning level that the skill requested stops applying. A skill marked `context: fork` differs, because its level covers the run of the forked subagent. Subagents keep their declared level for as long as they are running, except when the call that invokes them overrides it. All of these levels come from the `effort` key in the file's frontmatter, for example `effort: high`.